List-endpoint caching fails whenever a connected Model Context Protocol (MCP) server might scope its state to a session. A protocol version that let clients run session and sessionless modes at once would therefore have prevented the caching benefit. Version negotiation handles the transition instead: unmigrated servers get the old protocol from a client that knows both versions, and all other servers get the new one. SEP-2567, the sessionless MCP proposal created on 2026-03-11, made this choice.